`model`, `transcript` and `attachment` let a `RepResult` document what happened during one repetition (rep) in hillclimb state schema v2, the claude-api skill's `state.json` format. `model` is the id of the model that produced the rep, taken from the response. `transcript` is an array of `Turn` objects, one per system, user, assistant or tool step. `attachment` is a relative path to a screenshot of that rep's output. All three are optional.

```ts
model?:      string,
attachment?: string,
transcript?: Turn[],
```